A marketing team lead remembers uploading three PDFs to claude.ai yesterday, yet the usage export her administrator shares lists far more files against her name. She suspects a bug.

The export comes from `GET /v1/organizations/analytics/users` (Claude Enterprise plan, API key with the `read:analytics` scope), and the field is `chat_metrics.distinct_files_uploaded_count`. Despite its name, it counts distinct files linked to the user. That covers her uploads and also images that Claude's tools return while it works, though usually not files Claude delivers to her in Chat. With code execution and file creation switched on, an image or PDF uploaded to a chat often counts as two files, so her three PDFs may appear as six. A long block of text pasted into Chat usually adds one file as well. Over a date range the value is approximate, with typical error under 2%.